**Q: I deleted a worktree from another terminal while Claude Code was still working in it. My command hooks kept running, but from where?**

Hook handlers normally run in the current directory with Claude Code's environment. When that directory no longer exists, as with a worktree or temp directory removed mid-session, Claude Code runs command hooks from the first of these that still exists:

1. the directory the session started in
2. the project root
3. your home directory
4. the system temp directory

To learn which one was picked, open the debug log, where Claude Code records a warning naming the fallback directory. A script that uses relative paths will resolve them from that fallback location.